**When a second Claude model is worth adding**

Work that exceeds a single context window can be divided, with the pieces passed to lower-cost Claude models; that arrangement is the orchestrator strategy. A different problem is a lower-cost model that gets stuck on hard decisions and nowhere else, which points to the advisor strategy. Before adopting an advisor on Claude Platform, check two things: what the advisor's model costs running alone at low effort, and how often the lower-cost model actually consults it, since an unconsulted advisor cannot help.